An architecture firm is building an inventory dashboard for its Claude Enterprise organization. The developer wants lists of members, plugins and connectors, and plans to request one broad read-only permission on the assumption that it shows only settings and never what people have written.

That assumption fails for `read:org_audit`, the audit scope on an Enterprise Admin API key. It includes every read endpoint of the Compliance API, so where the Compliance API is enabled, a key with this scope reads members' chats, files, projects, artifacts, and session transcripts.

Since the dashboard has no use for that content, narrower scopes fit it: `read:members` for members and invites, `read:plugins` for plugins and their settings, and `read:connectors` for connectors (the Connectors API is in beta). A security audit tool that does need conversation content alongside configuration is the case for `read:org_audit`.